At-least-once delivery means that one upstream event can reach a client more than once. In the Beta MCP Events extension (`io.modelcontextprotocol/events`), the client handles this by dropping the repeats inside each subscription. It needs an identifier that doesn't change between deliveries of the same upstream event, and every occurrence includes one. That stable identifier is `eventId`, the field a client should compare when deciding whether an event is new.